The Customer Support Agent is one of the projects in Claude Quickstarts (GitHub repository anthropics/claude-quickstarts). It is a customer support agent powered by Claude. The project demonstrates how to use Claude's natural language understanding and generation capabilities to create an AI-assisted customer support system, and that system has access to a knowledge base.